An operations engineer at a furniture marketplace resumes support threads handed over from sellers' own Claude accounts. She wants her routing config to flag every model on which a seller's account trouble could cost a thread its earlier reasoning.

That reasoning travels in thinking blocks. The Claude API can leave out a thinking block produced by another account when that account is no longer in good standing. The rule applies to requests sent to these models:

- Claude Fable and Claude Mythos models
- Claude Opus 5, Claude Opus 5.5 and Claude Opus 5.6
- Claude Sonnet 5.5 and Claude Sonnet 5.6
- Claude Haiku 5.5

The flag should mark a risk to answer context, since availability is unaffected: the request still succeeds, and the model replies without the omitted reasoning. This depends on the block's origin, so repairing history edits does not change it.